One-hour caching, the longer prompt cache duration on Claude Platform, addresses caches that expire while a command is still running. Claude Opus 5.6 can be more likely to run long commands or tests, and the cache's default duration is 5 minutes. If an application's commands take longer than that, it should switch to the 1-hour cache duration. Writing to the 1-hour cache is more expensive, so the choice between the two durations depends on the workload.